**Q: I'm new to this. Can you walk me through what happens, step by step, when Sentry's Seer goes from a detected bug to a pull request?**

When an issue is detected, Seer, Sentry's AI debugging agent, queries source code and telemetry, drawing on errors, logs, spans and metrics, to build a comprehensive root cause analysis. Once Seer has a diagnosis, it hands that off to a Claude agent running on Claude Managed Agents, Anthropic's suite of APIs for cloud-hosted agents. The Claude agent then does three things in order: it plans a solution, implements the code change and creates a pull request. At that point the developer steps in, with a job that has shifted from writing the fix to reviewing it.